The `resolution` field on the Claude Compliance API's `admin_request_resolved` activity says how a member's request for admin action was resolved. It is optional and takes `"decision"`, `"unspecified"` or null. The value `"decision"` means that an admin of the organization approved or dismissed the request. Records stored before the field existed omit it, and further values may be added over time. The activity is returned by `GET /v1/compliance/activities`.